**Sign-in and settings for file transfers in Claude Code**

File transfers with connectors (beta) in Claude Code require signing in with your Claude account. They don't work with an API key or through a cloud provider. Three settings also turn them off, and any one of them is enough: `DISABLE_TELEMETRY`, `DO_NOT_TRACK`, and `CLAUDE_CODE_DISABLE_NONESSENTIAL_TRAFFIC`. If Claude can't send files to a connected app or save files from it, check that none of these is set.